**End customer onboarding for EFS on Amazon Bedrock**

Onboarding is the step that a platform, a company serving Claude through Amazon Bedrock, repeats for every end customer who uses Enterprise Frontier Safeguards (EFS). It comes after the customer's S3 bucket and KMS key have been chosen or set up. The first actions run in this order:

1. Check that the customer is eligible.
2. Create a user profile, which identifies the customer to Anthropic.
3. Wait for Anthropic to approve the profile.
4. Create a Bedrock project.
5. Link the project to the profile.